A note-taking app offers four ways to show Claude's reasoning, from hidden to headings only. Two options work at once, and the developer needs to know what the other two require.

These options map to `display` in the Messages API `thinking` field, which sets the text that thinking blocks hold. Two of the four values are in beta:

| `display` | Beta header |
| --- | --- |
| `"summarized"` | None |
| `"omitted"` | None |
| `"updates"` | `thinking-display-updates-2026-08-18` |
| `"titles"` | `thinking-display-titles-2026-12-01` |

The app adds the matching beta header whenever a user picks `"updates"` or `"titles"`. It must also drop `display` entirely when the thinking type is `"disabled"` or `"between_tools"`, because any `display` value with those types returns a 400 error. This request value fails, for example:

```json
{"type": "disabled", "display": "omitted"}
```